The log of one Claude Code runner at Yusuf's media company repeats `Poll failed` with a connection error, and the address of the company's proxy appears nowhere in the message.

For Claude Code's self-hosted Agent Proxy (public beta), this counts as a failed runner token check, the check that a runner registers through the proxy. It fails whenever the runner keeps logging `Poll failed` with a connection error that doesn't name the proxy. It also fails when `last_poll_at` in `/healthz` shows no time, or when `claude self-hosted-runner decode-token` prints claims in a session with no repository.

Yusuf works through three fixes:

1. Update every copy of the proxy.
2. Check that no device removes headers or query parameters.
3. Replace the runner.

If those don't help, he contacts his Anthropic account team.